After Tomasz pushed an edited settings file to the computers at a pediatric clinic, old Cowork tasks stopped disappearing. Members were signed in, switched to the clinic's organization, online, and opening the app daily.

A file Claude Desktop can't read explains this. Under the HIPAA configuration on Claude Enterprise, Claude Desktop deletes Cowork (local mode) tasks that have been inactive longer than `cleanupPeriodDays`, and the check needs to read that value. If `managed-settings.json` can't be parsed, Claude Desktop skips the check and deletes nothing.

The same skip happens when no managed value is set and the member's `~/.claude/settings.json` can't be parsed or sets an invalid value. A valid value is a whole number of 1 or more.

Tomasz should check that the `managed-settings.json` he deployed parses correctly. On computers without a managed value, the file to check is the member's own.